**Briefing: what N26 reported after a year with Claude**

**Subject.** Results that Anthropic's customer story attributes to the use of its AI assistant, Claude, at the European digital bank N26.

**Quantified results.** Two percentages describe the position one year after implementation. Up to 70% of tasks had been automated across targeted processes, and manual processing had fallen by up to 50% across specific processes. Anyone repeating these figures should keep the words "up to" and the limit to particular processes.

**Results given without numbers.** The story reports that manual processing time and backlogs decreased significantly, which let teams focus on higher-value work. Customers got faster answers and quicker resolution of critical issues. The accuracy and traceability of decision-making improved as well.

**Speed of delivery.** Carolina Tavares, Lead Product Manager at N26, said: "Deployment was rapid." For some opportunities, the team needed only 1-2 weeks to move from initial implementation to testing. That period applied to some opportunities and ended at testing. The story credits the pace to Claude's performance and straightforward integration.

**An example involving decisions.** Chargeback requests, in which a customer seeks to reverse a payment, can be complex cases with multiple verification requirements. For these, Claude translates the documentation, analyzes the claims and recommends decisions. Tavares said of this work that Claude "was able to identify some details that the human eye missed."

**Caveat.** These are claims made by Anthropic's account and by an N26 product manager about N26's own deployment, and no Claude model version is named alongside them.